**Troubleshooting: `/schedule` or claude.ai connectors are unavailable in Claude Code**

*Symptom.* You have a claude.ai account, yet Claude Code doesn't offer claude.ai connectors or `/schedule`.

*Likely cause.* Both features need your claude.ai login. They are unavailable while an Anthropic profile (a named credential configuration file) or Workload Identity Federation variables supply the session's credential.

*Check.* Run `/status`. A `Profile` row appearing where the `Login method` row normally is tells you that Claude Code chose a profile or federation source, and the row names it. When the profile is the credential in use, the `Organization` and `Email` rows show the account behind it.

*Fix.* First stop using that credential. The action depends on where it comes from:

| Where the credential comes from | What to do |
| :- | :- |
| `ANTHROPIC_PROFILE`, or `ANTHROPIC_FEDERATION_RULE_ID` with `ANTHROPIC_ORGANIZATION_ID` | Unset `ANTHROPIC_PROFILE` or either federation variable in the shell that starts Claude Code, and delete it anywhere else you set it, such as `~/.zshrc` or `~/.claude/settings.json` |
| Active profile, last signed in from Claude Code with a Console account and no API key | Run `/logout` |
| Active profile, last signed in with `ant auth login` | Run `ant auth logout` in your shell |
| Any other active profile | Move its file out of `configs/` in your Anthropic configuration directory |

The active profile is the one set by the `active_config` file in that directory, or a profile named `default`.

Next, restart Claude Code and run `/login` to select your claude.ai account.

*If it persists.* Should `/status` still list a `Profile` row, another profile or set of federation variables remains. Repeat the steps for it.